**The budget stop on a primary thread with async tools**

The budget stop blocks both new calls and new messages on the primary thread of a Claude Managed Agents session (beta) with async tools. Any new call from a script that is still open fails, and the failure has no event. Your next message gets a 400 error. A message that the API accepted just before the session reached the cap waits at least until you raise or remove the budget.